**Where MCP tokens go on a machine without a keychain**

On a host lacking an OS keychain, tokens obtained through the MCP Inspector's experimental `mcpdo` client end up on disk, and they are readable as plaintext unless a key is supplied. In-memory storage is never used, since the `mcpdo` commands run as processes apart from the daemon that holds the connections. The place the tokens are written is the shared `secrets.json` file.